**Preserved-thinking check: when it stays silent**

The preserved-thinking check, which matches replayed thinking blocks against the conversation that produced them, does not always make a failure visible. When the `drop_block`/`error` field is unset, a Claude API request can come back with no dropped blocks and no 400, so a clean response is not evidence of a pass. Some models enforce the check by default: the 5.6 models, Claude Fable 5.2, Claude Mythos 5.2 and, on the Claude API, Vertex and Foundry, Claude Mythos 5.1. On those, a request that sends the preserved-thinking header alone still gets the 400.